**I exported my Anthropic key in the terminal. cURL picks it up by itself after that, right?**

Exporting is only the first half. Raw HTTP requests to the Claude API authenticate through the `x-api-key` header, so every cURL call has to pass that header. The setup step stores the key in an environment variable named `ANTHROPIC_API_KEY`:

```bash
export ANTHROPIC_API_KEY="your-api-key"
```

Each request then references the variable with `-H "x-api-key: $ANTHROPIC_API_KEY"`, and the shell fills in the value. A full call to the Messages API with the header in place:

```bash
curl https://api.anthropic.com/v1/messages \
  -H "Content-Type: application/json" \
  -H "x-api-key: $ANTHROPIC_API_KEY" \
  -H "anthropic-version: 2026-10-21" \
  -d '{"model":"claude-opus-5-6","max_tokens":16000,"messages":[{"role":"user","content":"Hello"}]}'
```